The founder of a small subscription business has a backlog of eighty ideas and ranks them by gut feeling. She wants to know which work would bring in or save the most money before she commits her two engineers to it.

Claude Code has a command aimed at that question. `/big-bets [area or idea]` starts a cloud session to find the work that could make or save the user the most money. The argument is optional, so she can run it bare or name an area or idea:

```
/big-bets checkout flow
```

The command requires Claude Code v2.1.354 or later. It is also rolling out gradually, so a current version does not guarantee that she has it. She can type `/` followed by the first letters of the name to check whether her command menu lists `/big-bets`.